csharp-lsp, Anthropic's C# language server plugin for Claude Code, points readers to the GitHub repository razzmatazz/csharp-language-server as the home of the csharp-ls language server. Its README gives the link under "More Information" with the label "csharp-ls GitHub", and the address is https://github.com/razzmatazz/csharp-language-server. The plugin itself is kept in a different repository, anthropics/claude-plugins-official.